**Q: My signaling socket to Zoom RTMS is open, but I'm new to this and no data is showing up yet. What messages have to go back and forth first?**

Several handshake messages, each identified by a numeric `msg_type`, come before any media. The RTMS connection reference in the partner-built Zoom Plugin for Claude gives this order:

1. Send a handshake request (msg_type 1) on the signaling WebSocket.
2. Receive the handshake response (msg_type 2), which contains the media server URL.
3. Connect to the media WebSocket or WebSockets.
4. Send a media handshake request (msg_type 3) for the specific media types you want.
5. Receive the media handshake response (msg_type 4), which confirms the subscription.
6. Send Ready to Receive (msg_type 7).

Media data arrives after that last message. Types 1, 3 and 7 travel from client to server, while 2 and 4 travel from server to client.